"Weekly active users are up" is all that Hana's draft report says, and her director replies that this tells him very little. She needs a fuller way to examine one number.

The metrics-review skill, from the Product Management plugin in Anthropic's anthropics/knowledge-work-plugins repository, directs Claude to examine every key metric on five points:

- **Current value**: what the metric is today.
- **Trend**: whether it is up, down or flat compared with the previous period, and over what timeframe.
- **vs Target**: how it compares with the goal or target.
- **Rate of change**: whether the trend is accelerating or decelerating.
- **Anomalies**: any sudden changes, spikes or drops.

Applied to Hana's weekly active users, these checks separate cases her sentence blurs. A figure can be rising yet still below target, or rising at a slowing pace, or lifted by one sudden spike.